**Claude API clients and waiting calls on Amazon Bedrock**

The Claude API version of Claude Managed Agents doesn't make agent toolset calls wait for approval by default. A client built against it might therefore contain no code for calls that wait. Claude Managed Agents on Amazon Bedrock (beta) requires that code: the agent toolset, meaning the agent's built-in tools, defaults there to `auto`, or to `always_ask` where `auto` isn't available, and calls can wait under both.